The account-standing rule for preserved thinking lets the Claude API leave out a thinking block that another account produced, if that account is no longer in good standing. It applies to requests to Claude Fable and Claude Mythos models, Claude Opus 5, Claude Opus 5.5, Claude Opus 5.6, Claude Sonnet 5.5, Claude Sonnet 5.6 and Claude Haiku 5.5. The request still succeeds, and the model answers without that block's reasoning. Because the cause is the block's origin, fixes for edited histories do not help.